A query with two golden (correct) chunks that retrieves only one of them in its first k results earns 0.5 in the Claude Cookbook's contextual retrieval evaluation for RAG, published September 13, 2024. Credit is given only on exact string equality: the retrieved chunk's `original_content`, after `.strip()`, must be identical to the stripped golden text. Adding up these fractions, dividing by the number of all queries and multiplying by 100 gives the metric called Pass@k.

```python
chunks_found = 0
for golden_content in golden_contents:
    for doc in retrieved_docs[:k]:
        retrieved_content = doc["chunk"]["original_content"].strip()
        if retrieved_content == golden_content:
            chunks_found += 1
            break
query_score = chunks_found / len(golden_contents)
```